**I've got list, add, update and delete scopes for internal numbers in Zoom SIP Connected Audio, but only list, add and delete for internal call-out countries. Is that really the whole set listed?**

Yes. The granular OAuth scopes reference in the partner-built Zoom plugin (anthropics/knowledge-work-plugins) gives four operations for internal numbers and three for internal call-out countries. Every scope below is listed in `:admin` or `:master` form:

```
sip_connected_audio:read:internal_numbers
sip_connected_audio:write:internal_numbers
sip_connected_audio:update:internal_numbers
sip_connected_audio:delete:internal_numbers
sip_connected_audio:read:callout_countries
sip_connected_audio:write:callout_countries
sip_connected_audio:delete:callout_countries
```

Here `read` goes with the list endpoints and `write` with the add endpoints, while `update` and `delete` match the endpoints named for those actions.